An analyst at a hotel group that uses a Claude-based guest-messaging product notices that files in `review-summaries/` vanish within weeks while those in `review-cases/` remain. She asks the developer whether something is deleting them by mistake.

Lifecycle rules explain it. In the Terraform setup file for an Enterprise Frontier Safeguards (EFS) customer-held Amazon S3 bucket on Claude Platform, objects under `transcripts/` and `review-summaries/` expire after `transcripts_expiry_days` (default 28), and their noncurrent versions expire 3 days later. Separately, every object whose name begins with `review-` expires after `review_expiry_days` (default 2555, about 7 years), with noncurrent versions kept for that many days again.

A summary matches both rules, so the shorter limit applies, and its noncurrent version lasts at most 3 days. With the defaults, summaries go after 28 days. Lowering `review_expiry_days` also affects files already stored.